**Vim mode and custom keybindings in Claude Code**

*Longtime vim user here. If I turn on vim editing in Claude Code, does it replace my custom keybindings? And where is the switch?*

You turn it on through the Editor mode setting in `/config`, and it does not replace your keybindings. The two systems operate independently, at different levels. Vim mode is responsible for the text input itself: moving the cursor, switching modes and running motions. Keybindings, defined in `~/.claude/keybindings.json`, drive component-level actions, for example submitting a message or toggling todos.

Most Ctrl+key shortcuts pass through vim mode and reach the keybinding system. Escape is a key to watch, since in vim mode it takes you from INSERT to NORMAL instead of triggering `chat:cancel`.